Marisol leads a small web team whose members work in different tools: one in the terminal, one in VS Code, and one in the Claude Desktop app. All three want to leave their desks and keep steering Claude Code from a phone.

Claude Code's Remote Control covers all of them. It links claude.ai/code or the Claude mobile app to a session that keeps running on their own machine. The CLI offers three ways to start it:

- `claude remote-control` runs server mode.
- `claude --remote-control` opens an interactive session with Remote Control enabled.
- `/remote-control` turns it on from an existing session.

The Desktop app and the VS Code extension use the `/remote-control` command. The feature is available on Pro, Max, Ultra, Team, and Enterprise plans, and API keys are not supported. On Team and Enterprise, an Owner must first enable the Remote Control toggle in Claude Code admin settings.